A Server Card, the JSON file describing a remote MCP server, can leave blanks for the person connecting, and the kind of blank decides which MCP Inspector CLI flag fills it. A whole header left open, such as `X-Api-Key`, is given with `--header`, whatever letter case its name is typed in. A `{var}` template in the URL, or a variable within a header the card fixes, takes one `key=value` pair per use of `--card-var`.

```bash
mcp-inspector --cli --server-card https://example.com/mcp/server-card \
  --header "X-Api-Key: $API_KEY" --card-var region=eu --method tools/list
```